**What am I supposed to do with the `compaction` block that showed up in my response? Ignore it?**

Send it back. Compaction is the Claude API beta (Fable / Mythos 5/5.1/5.2, Opus 4.6+, Sonnet 4.6+) that summarizes earlier context server-side when a conversation grows large, and the `compaction` block it returns must be included in subsequent requests. In Python, store the whole content list as the assistant turn and extract the text separately:

```python
messages.append({"role": "assistant", "content": response.content})
reply = next(block.text for block in response.content if block.type == "text")
```

The first line preserves the block for later turns. The second is fine for displaying or returning the answer, but if `reply` is what goes into `messages`, the `compaction` block is lost.